The head of staff training at a hotel chain is planning workshops on Claude and wants to know which teams already use it heavily. She also wonders what else she could find out by asking. Her company is on the Claude Enterprise plan, which includes Analytics Chat, a feature for asking Claude plain-language questions about an organization's usage. Analytics Chat takes questions on five subjects: adoption, spend, seats, connectors and skills. Her first question matches the example pictured in Anthropic's changelog entry for the feature, where Analytics Chat answers which groups are most active. Provided she can see the All activity view under Analytics, she can ask that question and then move on to seats or skills. Claude replies with a chart, table or stat card plus a short written summary.